# Worked example: Claude Code on a CI runner

A team on the Max plan moves a scripted Claude Code job from a laptop to a CI runner. The runner has no saved login and authenticates with a token from `claude setup-token`.

**The model changes.** With no model set, a machine like this defaults to Sonnet 5.6. The team wants Opus, so the job names it and adds a fallback chain, a comma-separated list of models for Claude Code to try when the primary fails:

```bash
claude --print --model opus --fallback-model sonnet,haiku
```

The flag covers that session alone and outranks any `fallbackModel` setting. To keep a chain across sessions, the team could put `{"fallbackModel": ["claude-sonnet-5", "claude-haiku-5-5"]}` in settings. Entries may be names or aliases, and `"default"` stands for the default model.

**Monday: the primary is overloaded.** Claude Code can move the request to the chain. It can do the same for an unavailable model, another non-retryable server error, a model the account can't use, or an LLM gateway's own 400, 401, 402, or 403. A safety classifier flag can also move a request to another model.

**Tuesday: a rate-limit error.** No switch occurs. Transport errors, authentication and request-size errors from the Anthropic API, and an organization policy-check denial are treated likewise.

**Wednesday: `API Error: 400 Invalid effort level`.** The team updates the runner to Claude Code v2.1.314 or later and starts it again. The failure continues, so they strip the `output_config.effort` key from `CLAUDE_CODE_EXTRA_BODY`.